`registerAppTool` and `registerAppResource` are the TypeScript functions that Anthropic's `build-mcp-app` skill uses to attach a widget to an MCP tool. Both come from `@modelcontextprotocol/ext-apps/server`, along with `RESOURCE_MIME_TYPE`. The first registers the tool that returns data. The second registers the resource, whose callback returns `contents` with `uri`, `mimeType` and the HTML as `text`.

```typescript
import { McpServer } from "@modelcontextprotocol/sdk/server/mcp.js";
import { registerAppTool, registerAppResource, RESOURCE_MIME_TYPE }
  from "@modelcontextprotocol/ext-apps/server";
import { z } from "zod";

const server = new McpServer({ name: "contacts", version: "1.0.0" });

registerAppTool(server, "pick_contact", {
  description: "Open an interactive contact picker",
  annotations: { title: "Pick Contact", readOnlyHint: true },
  inputSchema: { filter: z.string().optional() },
  _meta: { ui: { resourceUri: "ui://widgets/contact-picker.html" } },
}, async ({ filter }) => {
  const contacts = await db.contacts.search(filter);
  return { content: [{ type: "text", text: JSON.stringify(contacts) }] };
});
```